**Requirements on agents referenced in `multiagent.coordinator.agents`**

`multiagent.coordinator.agents` is the list of agents that a coordinator may spawn as session threads, set on the `anthropic_beta_agent` resource of the Anthropic Terraform provider. Every agent it references has to meet three conditions: it must exist, it must not be archived, and it must not have `multiagent` set itself. The last condition gives a depth limit of 1. Below, `worker` is an agent with no `multiagent` attribute.

```terraform
multiagent = {
  coordinator = { agents = [{ agent = { id = anthropic_beta_agent.worker.id } }] }
}
```